# Worked example: a tunnel, its certificates and its token (Anthropic Python SDK, beta)

This example follows one tunnel through the beta resource `client.beta.tunnels` in the Anthropic Python SDK. Here `client` is the SDK client, `tunnel_id` and `certificate_id` are identifiers, and each name ending in `_params` is a dictionary of request parameters.

```python
tunnels = client.beta.tunnels

# 1. The tunnel
tunnel = tunnels.create(**tunnel_params)
tunnel = tunnels.retrieve(tunnel_id)

# 2. Its certificates
cert = tunnels.certificates.create(tunnel_id, **cert_params)
certs = tunnels.certificates.list(tunnel_id)
cert = tunnels.certificates.retrieve(certificate_id, tunnel_id=tunnel_id)

# 3. Its token
token = tunnels.reveal_token(tunnel_id)
token = tunnels.rotate_token(tunnel_id, **rotate_params)

# 4. Archiving
cert = tunnels.certificates.archive(certificate_id, tunnel_id=tunnel_id)
tunnel = tunnels.archive(tunnel_id)
```

Step 1 sends POST /v1/tunnels and then GET /v1/tunnels/{tunnel_id}, and each call returns a `BetaTunnel`. To see several tunnels, `list(**params)` sends GET /v1/tunnels and returns a `SyncPageCursor[BetaTunnel]`.

In step 2, creating and listing share the path /v1/tunnels/{tunnel_id}/certificates. The POST returns a `BetaTunnelCertificate`, and the GET returns a `SyncPageCursor[BetaTunnelCertificate]`. Fetching a single certificate sends GET /v1/tunnels/{tunnel_id}/certificates/{certificate_id}. Its signature is `retrieve(certificate_id, *, tunnel_id)`, so the tunnel has to be named by keyword, and the result is a `BetaTunnelCertificate`.

Both calls in step 3 are POST requests that return a `BetaTunnelToken`. `reveal_token(tunnel_id)` goes to /v1/tunnels/{tunnel_id}/reveal_token and takes only the tunnel ID, while `rotate_token(tunnel_id, **params)` goes to /v1/tunnels/{tunnel_id}/rotate_token and also accepts parameters.

Step 4 uses the two archive methods. The certificate call, `archive(certificate_id, *, tunnel_id)`, sends POST /v1/tunnels/{tunnel_id}/certificates/{certificate_id}/archive and returns a `BetaTunnelCertificate`. The tunnel call sends POST /v1/tunnels/{tunnel_id}/archive and returns a `BetaTunnel`.